**Wrong endpoint for the token, or wrong organization for the app**

Two unrelated mistakes look alike in the Claude API's linked billing beta. In one, the credential doesn't suit the endpoint: a customer's access token isn't accepted everywhere (Message Batches refuses it), and your operator service account must make that call. In the other, your organization isn't billed directly by Anthropic, which therefore can't charge customers for you, so customer billing has to come from an organization that pays Anthropic directly. Either one surfaces as a `403 permission_error` carrying no error code.